`output-300k-2026-03-24` is a Claude API beta that raises the `max_tokens` cap to 300,000 for Message Batches, which process Messages API requests asynchronously. It applies on supported models only; Claude Opus 5.6 and Claude Sonnet 5.6 are not among them. In the Go SDK, the name goes in the `Betas` field of `BetaMessageBatchNewParams`, and the batch goes through `client.Beta.Messages.Batches`.

```go
params := anthropic.BetaMessageBatchNewParams{
    Betas: []anthropic.AnthropicBeta{"output-300k-2026-03-24"},
}
```